**Q: The link is right there in my agent's system prompt, yet `web_fetch` comes back with `url_not_in_prior_context`. Claude can obviously see it. What gives?**

Being visible to Claude isn't the test. In Claude Managed Agents, `web_fetch` accepts a URL only if it appeared earlier in a qualifying part of the session, and the system prompt isn't one. The agent receives the `url_not_in_prior_context` error result when a URL appears only in:

- the agent's system prompt
- Claude's own output
- an attached document
- the output of a tool such as `bash`, `read`, or an MCP tool

Moving the link into an attachment, or having `bash` print it, therefore won't help. Send the URL in the text of a `user.message` event, and it counts as having appeared in the session.